Months ago, a developer on a data pipeline tried to make her log-scanning subagent compact its conversation within a smaller window than the main session used. Her team sets the window with `CLAUDE_CODE_AUTO_COMPACT_WINDOW`, and the smaller value she gave the subagent was simply ignored, so she removed it.

That value is worth restoring. Compaction replaces a long conversation with a summary, and `autoCompactWindow` is a subagent's own setting for the window. Claude Code 2.1.312, released October 27, 2026, changed a subagent's `autoCompactWindow` so that it lowers the window set by `CLAUDE_CODE_AUTO_COMPACT_WINDOW`, a case where it previously had no effect. The setting works in one direction only: it still never raises that window. Her smaller value for the log scanner now applies, while a larger value on another subagent would leave the variable's window in place.